**A shell script that grabs a thinking block by mistake**

A script that reads whatever comes first in the `content` list of an `ant messages create` response may not get the reply, since a request to `claude-opus-5-6` can return a thinking block in that slot. Asking for the block whose type is `text` avoids depending on order. In the Anthropic CLI, this is a GJSON path given to `--transform`, paired with `-r` so that the string prints without quotes:

```sh
--transform 'content.#(type=="text").text' -r
```